**The ID from the address bar is the wrong one**

An automation engineer at a retailer copies a project ID out of his browser and plans to use it to label Claude projects by script.

The Admin API for project tags on Claude Enterprise (beta) uses the `claude_proj_` ID instead of the ID in the project's URL. The exception is the new version of projects, where it uses the `chan_` ID from the URL. To list IDs, he calls:

```
GET /v1/organizations/analytics/apps/chat/projects?date=YYYY-MM-DD
```

The date must be at least one day old, and the call returns only projects that had chat activity on that date, so a quiet project needs a day when it was used. The call requires the `read:analytics` scope, which means turning on the Analytics API and adding that scope to his key.